The engineering lead at a veterinary clinic chain wants AI agents that look up appointment slots in a booking system that answers only on the company network. She would like to run the agent server herself, on Kubernetes or with Docker Compose, and she is looking for the way to get started.

What she describes is self-hosted Claude Managed Agents. Its server connects to Model Context Protocol (MCP) servers, which give agents tools for other systems, from inside her own network. Access comes by request: she contacts her Anthropic account team and asks for self-hosted Claude Managed Agents.

A colleague of hers may not need to ask at all. Someone who belongs to a Claude Console organization that already has access signs in at https://platform.claude.com and switches to that organization.